**The costs of agent specialization**

Agent specialization introduces routing complexity, Anthropic warns in its January 23, 2026 article "Building multi-agent systems: When and how to use them." The orchestrator, the lead agent that delegates work, must classify each request correctly and send it to the right specialist, and misrouting leads to poor results. Keeping several specialized agents also increases prompt maintenance overhead. The article concludes that specialization works best when domains are clearly separable and routing decisions are unambiguous.